Why does the traffic dashboard show sessions that stay open for hours, when staff at the ski resort ask Claude about lift status in short bursts? The developer who linked Claude to the resort's internal tools expected a fresh HTTPS request for every question, and she nearly reported the open sessions as a leak.

Those sessions are normal for an MCP tunnel in Claude Enterprise. The component named `tunnel-client`, the tunnel client, makes long-lived connections at runtime on 443 TCP to two hostnames: `elm.relay.anthropic.com` and `maple.relay.anthropic.com`. It connects over WebSocket, and all calls share the connection instead of each opening its own. Her outgoing rules need to allow both hostnames on 443 TCP for as long as the stack runs. She should also leave the sessions alone, because closing a connection ends the calls on it.